**Is there a way to work on Adobe Experience Manager content from Claude?**

Yes. The Claude marketplace has a plugin listing named Adobe Experience Manager, with the summary line "Manage your Adobe Experience Manager content" and an "Add to Claude" button for adding it. Adobe Experience Manager is shortened to AEM in the listing. As the listing describes it, the plugin covers two kinds of work: handling pages and content fragments (creating, editing, searching and publishing them) and handling assets (searching for them and generating renditions). The listing is found at claude.com/marketplace/plugins/adobe-experience-manager.